**Clean shutdown for a Python worker that uses memory stores**

Before it exits, a worker in a self-hosted Claude Managed Agents (beta) sandbox can upload changed memory files and delete the store directories. A Python SDK entrypoint allows for this by turning a container stop into a task cancellation:

```python
async with AsyncAnthropic() as client:
    worker = EnvironmentWorker(client, workdir="/workspace")
    task = asyncio.create_task(worker.handle_item())
    loop = asyncio.get_running_loop()
    loop.add_signal_handler(signal.SIGINT, task.cancel)
    loop.add_signal_handler(signal.SIGTERM, task.cancel)
    with contextlib.suppress(asyncio.CancelledError):
        await task
```

The parts are `handle_item()` run as an asyncio task, `task.cancel` registered for both signals, and `asyncio.CancelledError` suppressed around the `await`.